After a colleague gives you access to a classic project in Claude on a Team or Enterprise plan, you learn of it by email. The notification lets you know about the newly shared project and states which permission level you were given. To find and open that project later, go to the Projects section and look under the tab named "Shared with you", where projects shared with you appear.